**The init `SystemMessage` as an early source of the session ID**

The init `SystemMessage` in the Claude Agent SDK carries the session ID before the result message arrives. Where the ID sits depends on the language. In TypeScript it is a direct field on the init message. In Python it is nested inside `SystemMessage.data`. The same ID is also available later in the `session_id` field of the result message (`SDKResultMessage` in TypeScript, `ResultMessage` in Python), and it is the value that resume and fork require.